**Q: I'm new to this. Our developers connect a bunch of MCP servers to Claude Code, and I'd like to see which server and tool got called and with what arguments. Is there a switch for that?**

There are two parts: enable Claude Code's OpenTelemetry logs exporter, which sends events, and set `OTEL_LOG_TOOL_DETAILS=1`, which adds call detail.

```bash
export CLAUDE_CODE_ENABLE_TELEMETRY=1
export OTEL_LOGS_EXPORTER=otlp
export OTEL_EXPORTER_OTLP_PROTOCOL=grpc
export OTEL_EXPORTER_OTLP_ENDPOINT=http://localhost:4317
export OTEL_LOG_TOOL_DETAILS=1
claude
```

MCP operations then produce structured events (`mcp_server_connection`, `tool_result`, and `tool_decision`) with details such as the server name, tool name, and call arguments, alongside the standard identity attributes. If you leave `OTEL_LOG_TOOL_DETAILS` unset, those events drop the identifying detail.